**Is every successful response in a thread saved?**

*I assumed that once the Claude API answers a turn of a message thread, that turn is stored and its ID is good for the next request. True?*

Not always. In the message threads beta (`message-threads-2026-08-12`), serving a turn and storing it are separate things. A response that ends in a tool call cut off by `max_tokens` is one example: you receive it, but the API doesn't keep it, so passing its `id` as `previous_message_id` returns a 404 with `thread_not_found`.

You get the identical error if the thread has expired, or if a fallback model wrote the previous response under server-side fallback. Keep your own copy of the conversation so you can resend it in a new `"thread": {"type": "create"}` request.